Pinning model inference to a specific geography on Claude Platform on AWS is the job of a workspace default or of `inference_geo`, a per-request parameter supported on Claude 4.6 and later models. Binding a workspace to `us-west-2`, for example, does not accomplish it. A workspace's AWS region only sets the gateway endpoint for calls and the scope of AWS-side resources (IAM, CloudTrail, billing).